The Claude 3 models were unable to support parallel tool calls when tool use became generally available on May 30, 2024. Anthropic stated this limitation in the same announcement that introduced streaming, forced tool use, and image support for the feature. Tool use is the capability that lets Claude interact with external tools and APIs.